John Wang, a co-founder quoted on Anthropic's customer support solutions page, said: "Claude performed so well that we're reevaluating our entire model infrastructure." Wang gave two reasons for that assessment. He found the reasoning capabilities significantly better, and he said the conversational tone felt much more natural even out of the box. The quotation names Claude without specifying a model version.